Only Claude Enterprise organizations can list their members' effective spend limits and period-to-date spend through the Claude API; a Claude Console organization cannot use this report. The request in question is `GET /v1/organizations/spend_limits/effective`, named List Effective Spend Limits. A single error code belongs specifically to this method: an HTTP 400 response whose code reads `organization_type_not_supported`.